The Claude Cookbooks recipe "Unblocking code review with the Claude Agent SDK" divides the work on a pull request among three roles. One agent finds bugs. A fresh agent then proves each bug with a failing test. A patcher fixes each bug that has been proven. The verdicts are not left to the agents: code decides every proof and every fix.